# Code review: tracking subagents with Managed Agents webhooks

This Python function handles Claude Managed Agents webhooks (beta) for multiagent sessions, where the session's agent calls additional agents that run in child threads. `event` is the already verified and parsed delivery.

```python
def describe(event):
    kind = event["data"]["type"]
    if kind == "session.thread_created":
        return "subagent started"
    if kind == "session.thread_terminated":
        return "subagent finished, or session ended"
    if kind == "session.status_idle":
        return "session awaiting input"
```

**Comment 1.** `session.thread_created` covers more than subagents. It also fires when the session's advisor is consulted and for every thread of a workflow run. The label should say that a thread opened.

**Comment 2.** A subagent that completes its work becomes `idle`, not `terminated`, so the second branch misses ordinary completion. `session.thread_terminated` means the thread was archived or ran out of retries. An advisor thread terminates when its consultation is done, and workflow run threads terminate when the server archives them, by the end of the run.

**Comment 3.** That same event is limited to child threads. The end of the primary thread, including archiving the whole session, shows up only as `session.status_terminated`.

**Comment 4.** `session.status_idle` is the event stream's name. The webhook is `session.status_idled`, just as the stream's `session.status_running` becomes `session.status_run_started`.

**Comment 5.** `session.thread_idled` is unhandled. It reports an agent in a multiagent interaction waiting for input. Like `session.thread_terminated`, it also fires for workflow run threads.

```python
LABELS = {
    "session.thread_created": "thread opened",
    "session.thread_idled": "thread awaiting input",
    "session.thread_terminated": "child thread terminated",
    "session.status_idled": "session awaiting input",
    "session.status_terminated": "session terminated",
}

def describe(event):
    return LABELS.get(event["data"]["type"])
```